# Design Note: Tenant Isolation for Files in the Claude Files API

**Context.** A multitenant application serves several customer accounts, called tenants, and stores each one's documents with the Claude Files API. No tenant should reach another's files.

**Constraint.** The isolation boundary for files is the workspace. A file does not belong to the end user, conversation or session that produced the upload. Whichever API key has access to a workspace can access all files uploaded there.

**Decision.** Create one workspace per tenant. This gives each tenant's data hard isolation from every other tenant. A tenant's files are accessed only with keys scoped to that tenant's workspace.

**Rejected option.** Tenant files do not go in the Default Workspace. All service accounts can use it, as can all users whose organization role permits API access, in addition to the workspaces they have been added to.

**Capacity.** The default ceiling is 1,000 workspaces per organization. A product that expects more tenants than that should contact its account team for additional workspaces.

**Cloud platforms.** On two platforms, the cloud provider's IAM (identity and access management) controls who can access a workspace, and the two behave differently:

| Platform | How IAM relates to workspaces |
| --- | --- |
| Claude Platform on AWS | A policy can name a specific workspace to grant or deny access. |
| Claude Models on Google Cloud (Anthropic managed) | A role covers every workspace in the Google Cloud project. |

On Google Cloud (Anthropic managed), placing tenants in different workspaces of one project does not limit who can read, use or manage those workspaces' resources. Review the platform's access rules before relying on workspaces for tenant separation on either platform.